**What the example model grader reports about a solution**

One to three key strengths, one to three key areas for improvement, a concise explanation of the assessment and a number from 1 to 10: this is the evaluation that an AI model acting as grader is asked to return in Claude Academy's course on Claude with Google Cloud's Vertex AI. The example grading prompt requests all of it as one structured JSON object. The two arrays are named "strengths" and "weaknesses", the explanation is "reasoning", and the number is "score".